Tomás, a backend developer, maintains a service whose memory use keeps growing until it slows down. He wonders which kinds of monitoring data he could bring into his coding session, since logs alone haven't explained the problem.

If his team uses Dynatrace, the Dynatrace plugin for Claude Code covers more than logs. Its Claude marketplace listing says it pulls data from the Dynatrace environment directly into the session, and it names five kinds:

- root cause details
- logs
- metrics
- traces
- CPU/memory profiling

For Tomás, the memory profiling bears most directly on the growth he is chasing, while metrics and traces give him other views of the same service. He connects Claude Code to his Dynatrace environment through the plugin and asks about the service in plain language.